Over a year, an accounting assistant on Claude Opus 5.6 accumulated 28 functions, each flagged so that the model's arguments must match its schema. In a trial against Claude Fable 5.2, the same request comes back as a 400 error.

The flag is `strict: true`, part of structured outputs, and Claude Fable 5.2 has lower schema complexity limits for that feature. It allows 20 strict tools, while Claude Opus 5.6 allows 256. With 28 strict tools the request is over the limit, and any request over a limit returns a 400 error.

The team needs to bring each request down to 20 strict tools or fewer. The tool count is only one example of the lower limits, so every request should also be compared with the rest of Claude Fable 5.2's schema complexity limits before traffic moves.